**We just moved to Java 21 and I'm keen to try virtual threads! Can the Anthropic client run its async callbacks on them? Ours block on database calls.**

Yes, and blocking callbacks are the case for it. The Anthropic Java SDK runs callbacks chained with methods like `thenApply` on the client's completion executor, and the `completionExecutor` builder method (in the latest SDK version) replaces the default:

```java
import com.anthropic.client.AnthropicClientAsync;
import com.anthropic.client.okhttp.AnthropicOkHttpClientAsync;
import java.util.concurrent.Executors;

AnthropicClientAsync client = AnthropicOkHttpClientAsync.builder()
    .fromEnv()
    .completionExecutor(Executors.newVirtualThreadPerTaskExecutor())
    .build();
```

Java 21 is the minimum for virtual threads. Any service of yours still on an older JDK should pass `Executors.newCachedThreadPool()` in the same place. In both cases, keep the executor exclusive to this client, since closing the client shuts it down.